# How to Mark a Case Result in a TestDino Manual Run

This procedure follows the testdino-manual-runs skill from the TestDino plugin in anthropics/claude-plugins-community. It takes one of the skill's own sample requests as its goal:

```text
mark TC-156 as passed in RUN-12
```

**Step 1: Establish the project.** If the `projectId` is not known, the skill has Claude call the `health` tool before anything else. When the project is already known, this call is not required by the flow.

**Step 2: List the cases in the run.** The skill instructs Claude to call `list_run_test_cases` before it changes any individual case. The run is named through `runId`, and the user's `RUN-12` works there directly, because that parameter takes a counter-style ID as well as an internal ID.

**Step 3: Identify the case.** The `rtcRef` parameter points to a case within the run. Three kinds of value are allowed: the run test case row ID, a case key such as `TC-156`, or the ID of the underlying test case. The key from the request is therefore usable as typed.

**Step 4: Write the result.** The change itself goes through `update_run_test_case`, the tool that assigns a case, changes its result or updates its elapsed time. The new outcome belongs in `updates.result`. Although that field accepts both a display form and a canonical form, the skill describes canonical values as the safest choice, naming `passed`, `failed`, `blocked`, `skipped`, `retest` and `untested`. For this request the value is `passed`.